Must every skill that a Claude agent uses be attached in the agent's `skills` array? In Managed Agents the answer is no, because a session can provide skills too. Consider Agent Skills (packaged instructions and resources for Claude) that a company already maintains in GitHub. The company can make them usable by mounting that GitHub repository on the session, and the skills are then loaded from it.